`@modelcontextprotocol/sdk` is the TypeScript MCP SDK installed beside the Anthropic SDK when a Model Context Protocol (MCP) server is wrapped as custom tools for Claude Managed Agents (beta). The other non-Python languages have their own installs:

| Language | Install |
| --- | --- |
| TypeScript | `npm install @modelcontextprotocol/sdk` |
| Go | `go get github.com/modelcontextprotocol/go-sdk` |
| C# | `dotnet add package ModelContextProtocol` |
| Java | `com.anthropic:anthropic-java-mcp` |
| PHP | `composer require mcp/sdk` |
| Ruby | `bundle add mcp faraday event_stream_parser` |
| Rust | `cargo add rmcp --features client,transport-streamable-http-client-reqwest` |

Serving the tools with `EnvironmentWorker` is possible only in Python, TypeScript, and Go.